# Questions about exporting Claude for M365 data from a Mac

**Is there a tool for this?**
Yes. Install the `claude-for-msft-365-install` plugin and run `/claude-for-msft-365-install:export-data`. The plugin includes export scripts for both macOS and Windows.

**Can the script alter Office's data?**
No. It only reads Office's storage, and the folder you name is the only place it writes. To see what it would find, run it with no arguments, which produces a report and copies nothing.

**Does it capture everything on macOS?**
It leaves out `claude-mail-style` and `claude-chat-history-second`. Preserving those takes a manual copy: close Office, then copy the storage folder of each app. For Outlook, that folder is:

```
~/Library/Containers/com.microsoft.Outlook/Data/Library/WebKit/WebsiteData
```

**What about someone who uses the add-in in Office on the web?**
The export does not reach Office on the web on a Mac or a PC, and it does not cover new Outlook on Windows either. Those users save their own skills, transcripts, Instructions and Writing style text.

**Where should the copies go?**
Off the device and outside the user's profile. Treat them as a secret. The same rule holds on Windows.

**The device is going to a colleague. What is left to do?**
First confirm that the off-device copy has every folder you copied. Then delete the output folder if it is on the device. On a Windows PC, also delete any folders that were moved out when a store swap was undone.

**Does that remove all Claude for M365 data?**
No. The add-in's own storage, which can hold credentials, stays in place until you remove the user's operating system profile or wipe the device.